**Why round 2 and round 7 can be compared**

Direct comparison between two rounds of improving a Claude-powered app rests on both having run the same thing: all cases of the fixed eval, at the rep count that was chosen. The `/claude-api hillclimb` loop therefore runs the whole set every round. Each round N then stores its outcome at two levels of detail, with the aggregate in `vN/summary.json` and one result per case in `vN/results.jsonl`.